**Q: Our Kubernetes cluster is private, with nothing exposed to the internet. Does that rule out Workload Identity Federation, since Anthropic can't fetch our signing keys?**

It's still possible. Each federation issuer (your registered OIDC provider) has a JWKS source, which controls how Anthropic gets the public keys that verify JWT signatures for Claude API access. There are three options:

- `discovery`, the default, suits any provider serving `/.well-known/openid-configuration` at its issuer URL.
- `explicit_url` points directly at a JWKS endpoint.
- `inline` lets you upload the key set yourself, for issuers that the public internet can't reach.

For a private Kubernetes cluster, pick `inline`.